An engineer at a language-tutoring service is editing the AWS KMS key policy so that only the tutoring workspace may use the company's encryption key. She needs one identifier for one workspace and would rather copy it from a browser than write code.

The identifier is the compartment ID, the value by which a customer-managed encryption key (CMEK) policy on Claude Platform names an allowed workspace. The Claude Console shows it:

1. Open the Data retention page at https://platform.claude.com/data-controls/retention.
2. Select the workspace from the dropdown menu at the top.
3. Copy the **Compartment ID** under **Encryption key**.

She selects the tutoring workspace before copying, then pastes the value into the `kms:EncryptionContext:anthropic:compartment_uuid` list in the key policy. For each further workspace that should use the key, she repeats the steps with that workspace selected.